**Code review: cited FAQ answers with the Python SDK**

This change sends FAQ entries to `claude-opus-5-6` through the Anthropic Python SDK with citations enabled. Three comments follow.

**1. Document type.** The first draft joined all entries into a plain text document. The Claude API chunks plain text and PDFs into sentences on its own. A list of FAQ entries fits a custom content document better, since that type lets us control citation granularity. The revised call is approved:

```python
response = client.messages.create(
    model="claude-opus-5-6",
    max_tokens=1024,
    messages=[{
        "role": "user",
        "content": [
            {
                "type": "document",
                "source": {
                    "type": "content",
                    "content": [
                        {"type": "text", "text": "Orders ship in two days."},
                        {"type": "text", "text": "Returns last 30 days."},
                    ],
                },
                "title": "Store FAQ",
                "context": "Maintained by the support team",
                "citations": {"enabled": True},
            },
            {"type": "text", "text": "Summarize this document."},
        ],
    }],
)
```

**2. Background notes.** The maintainer note is correctly placed in `context`, next to `title`, `source` and `citations`. Claude does not cite from `context`, so anything that should be citable belongs in a block inside `source`.

**3. Planned streaming handler.** The proposal reads only `text_delta` deltas, which would drop every citation. When streaming, citations come as `citations_delta` deltas within `content_block_delta` events:

```sse
data: {"type": "content_block_delta", "index": 0,
       "delta": {"type": "citations_delta",
                 "citation": {"type": "char_location", "cited_text": "...", "document_index": 0, ...}}}
```

That sample shows a plain text citation, while ours will have the type `content_block_location`. Each such delta brings a single citation, so append it to the current text block's `citations` list without replacing earlier entries. It carries the same `index` as that block's `text_delta` events and arrives after `content_block_start` and before `content_block_stop`.